**`workflows` disabled on a self-delegating Q&A agent (Claude Managed Agents, beta)**

`workflows: {"type": "disabled"}` goes with a `{"type": "self"}` roster when a one-question-at-a-time agent hands a question's reading of many sources or files to copies of itself. The `system` prompt then has no sentence about starting a workflow run. In the Python SDK:

```python
multiagent={"type": "multiagent_20261001",
            "subagents": {"type": "enabled", "predefined_agents": [{"type": "self"}]},
            "workflows": {"type": "disabled"}},
```

Workflows stay on for a question spanning hundreds of documents. They also stay on for a requested team of helpers or specialists, even one that works on a single item at a time.